**Where's the setting for which Slack channels Claude searches, and who can change it?**

In Claude Tag it's called **Channels Claude can search**, and changing it requires an Owner of your Claude organization.

Open [**Claude's access > Channels**](https://claude.ai/admin-settings/claude-tag?access=channels) and pick the scope you want to change: the **Slack** page, a workspace's page, or a single channel's page. On that page, go to the **Advanced** tab and look in the **Channels** group. The setting is made per scope, so one workspace or one channel can have a value different from the **Slack** page. You choose between **All public channels**, the default, and **Only channels Claude is in**, which limits workspace search to public channels Claude has been added to.